**Q: Can I shrink the thinking allowance for a Claude Haiku 4.5 agent in Claude Managed Agents? It only renames files and sorts short notes, so I'd like to give it a tiny one.**

No. When an agent runs on a Claude 4.5 model such as Claude Haiku 4.5, Managed Agents uses extended thinking, the mode in which Claude thinks against a token budget. Managed Agents fixes that budget, and you can neither lower nor raise it.

You may be thinking of `budget_tokens`, which a Messages API request sends along with `"type": "enabled"` in its `thinking` field. A Managed Agents agent has no `thinking` field, so that value has no place in the agent's definition.

The fixed budget applies only to Claude 4.5 models. On other models, Managed Agents uses adaptive thinking, where Claude determines whether and how much to think.